One filter belongs in any script that works out Claude API per-token rates from the Usage and Cost Analytics API. The script divides amounts from the `/cost` endpoint by token counts from the `/usage` endpoint, row by row, and for one service tier the token cost always reads zero. Those rows would come out as a rate of nothing per token, so they are removed before the division. The rows to remove are the ones whose `service_tier` is `priority`.